**Q: I figured a brief from the competitive-brief skill should play down our rivals and show off our cleaner architecture, since it's for our own team. Isn't that the point?**

The competitive-brief skill in Anthropic's product-management plugin advises the opposite on both counts. It says to be honest about competitor strengths, because dismissing competitors makes the analysis useless. It also says to focus on what matters to customers and not on what matters to product teams, adding that "Customers do not care about architecture elegance." A brief that follows this advice credits a rival where the rival is strong and compares products on the things customers value.